**Where Bedrock keeps prompts before an S3 bucket is connected**

Copies of prompts and responses go into AWS-managed storage on Amazon Bedrock for as long as the customer has not connected an Amazon S3 bucket of their own. Connecting that bucket is the step required before Anthropic's misuse-detection offering, which is compatible with zero data retention, counts as live on Bedrock. The offering in question is Enterprise Frontier Safeguards (EFS).